Doing the work in Excel itself, instead of asking users to move content between tools, is the benefit one customer credited with driving a step change in productivity. The remark was among the customer quotes that Anthropic published when it announced Claude for Microsoft 365. According to that customer, Claude for M365 was being rapidly adopted at the company named in the quote, ServiceNow.